**Q: I keep agent view open all day and want my next few tasks to use a different effort level, maybe fast mode too. Do I have to quit and relaunch `claude agents`?**

You can change both from the dispatch input, the field at the bottom of Claude Code's agent view where you type new tasks. Claude Code v2.1.299 let `/effort` and `/fast` typed there set the effort level and fast mode for the sessions that you dispatch next.

The same release added a picker. Type `/model`, `/effort`, or `/fast` with no value and a picker opens so that you can choose:

```text
/effort
```

Agent view is in research preview, and versions before v2.1.299 may not handle these commands in the dispatch input this way.